**Why a Slack channel keeps its workspace's repositories after getting its own Claude Tag bundle**

Adding a bundle to one Slack channel in Claude Tag doesn't take away what the channel already inherits. Suppose a bundle on the **Slack** scope (every connected workspace and channel) grants one repository, a workspace bundle brings a plugin, and the channel's own bundle grants a second repository. Claude has both repositories and the plugin in that channel. Each narrower scope adds on top of the wider ones, because a channel's access is the union of all bundles applying at the channel, its workspace, and **Slack**.